Priya administers Claude for a design agency on a Claude Enterprise plan. Her research team wants to try everything, experimental features included, while the account managers should get only finished features. Flipping dozens of switches for each team feels tedious.

Custom roles, which define the features that members can use, have a bulk setting for this. While creating or editing a role in Organization settings > Roles, Priya opens the Capabilities tab and picks a Capability access option. "All capabilities" suits the researchers, because it grants every capability, including those in beta and research preview. "All generally available" suits the account managers, because it grants every generally available capability.

Two limits still apply. A feature turned off at the organization level can't be granted by any custom role, and custom roles affect only members whose role is set to "Custom."